A developer of an event registration service pastes a long Python program into Claude's instructions so that it can list the fields of a PDF form. The code takes up room in the context window, the space shared by instructions and conversation.

In an Agent Skill, a package of `SKILL.md` instructions and bundled files, an instruction file can simply reference an executable script. Claude can run that script without loading its contents into context. For example, a Skill holds `pdf/forms.md` and `pdf/extract_fields.py`, and `forms.md` tells Claude to run this from the file's own directory:

```bash
python ./extract_fields.py <input.pdf> <fields.json>
```

The relative path `./extract_fields.py` refers to `pdf/extract_fields.py`, which extracts the form fields and stores them as JSON at the output path. The developer moves the pasted program into such a file and keeps only the command in the instructions.